Changing the opt statuses of numbers assigned to a Zoom Phone SMS campaign uses a different OAuth scope from viewing them. For "Update opt statuses of phone numbers assigned to SMS campaign", the Zoom plugin's reference file `granular-scopes.md` (in the GitHub repository anthropics/knowledge-work-plugins) names `phone:update:sms_campaign_number_opt_status:admin` or its `:master` counterpart. For "List opt statuses of phone numbers assigned to SMS campaign", it names `phone:read:sms_campaign_number_opt_status:admin` or its `:master` counterpart.